Two administrators at an architecture firm share the job of maintaining their Claude organization's list of blocked labels from Microsoft Entra-connected accounts. One notices that a label has dropped off the list, and neither remembers removing it.

Claude Enterprise audit logs have two sensitivity label events, both with a date added of 2026-11-23. `org_sensitivity_label_blocked` records a label being added to the organization's blocked labels. It carries `entra_tenant_id`, `label_id`, `signer_oid_hash` (a hash identifying the Microsoft account that signed in) and `role_template_id` (that account's Microsoft Entra role ID).

`org_sensitivity_label_unblocked` records a label being removed and carries `entra_tenant_id` and `label_id`. It is also logged when the label's Microsoft Entra tenant was disconnected, so they should check for `org_entra_tenant_unlinked` with the same tenant ID.